Finding the Claude Docs documents of a Claude Enterprise organization through the Compliance API doesn't require collecting IDs from chat messages, because they are listed separately. Their entries carry an empty `versions` list and a `published_version_id` of `null`. To single them out, call List code artifacts and pick the entries whose `artifact_type` is `claude_docs`.